**Q: Do I really need `injectHosts`? My sandbox already has a domain allowlist.**

Set it on every `mask` entry. In Claude Code's `sandbox.credentials.files`, a masked file's real value is substituted by the sandbox proxy on outbound requests, and without `injectHosts` that value can be sent to any host the allowlist permits. The field is an array of host strings that narrows substitution to the hosts you name:

```json
{ "path": "~/.config/gh/hosts.yml", "mode": "mask", "injectHosts": ["api.github.com"] }
```

It doesn't replace the allowlist. Every host you put there must be permitted by `sandbox.network.allowedDomains` as well. Ports play no part in the matching, so you can't use the field to restrict substitution to one port.